**Q: A colleague told me Akil — New York City has several separate budget tools for Claude, not just one. Is that true?**

Yes, your colleague is right. Akil — New York City, which brings NYC public records into Claude, lists four tools with "budget" in the name: `akil_budget_changes`, `akil_budget_comparison`, `akil_budget_measures`, and `akil_budget_proposal`. Its budget and spending tools also include `akil_capital_projects` and `akil_borough_president_funding`. City contracts and spending is one of the areas that the marketplace listing says you can explore. Before concluding anything from budget figures, follow Akil's advice to check reporting periods, along with source references, coverage, and result limits.